**Q: An old slide deck of ours cites "$6.21 per attempt, most accurate setup" for Claude coding agents. What was that, and is it still current?**

That figure comes from the August 24 to 25, 2026 runs of Anthropic's internal agentic-coding benchmark. A Claude Opus 5 executor (the model doing the work) consulted a pre-release snapshot of Claude Fable 5.1 as its advisor, about twice per attempt on average, for $6.21 USD per attempt. It was the most accurate configuration measured at the time.

The consultations cost $2.47 USD per attempt. The executor spent $1.26 USD less than Claude Opus 5 alone at its default effort, which covered about half of the advice.

Date the claim on your slide. The top score now reported on that benchmark is 93.5%, from Claude Fable 5.2 alone at `high` for $5.39 USD per attempt, with one attempt per task.